**Q: Someone told me to "ping with zero tokens" while Claude waits on a slow async tool. Which request do I send, exactly, and when?**

Resend the previous request, which is the one that Claude answered with the wait call (its call to the wait tool for async tools). Set this on the repeated Claude Messages API request:

```
max_tokens: 0
```

Timing is the other half: the repeat has to go out before the prompt cache expires. A wait that outlasts the cache's lifetime loses the cache, and the zero-token request is the way to keep it through a long wait such as a slow video transcode.

Not every request can use `max_tokens: 0`, so confirm that yours is eligible under the rules for pre-warming the cache before you depend on this technique.